Thinking, calling tools and working across subagents all need output room, and Claude Opus 4.8 and Claude Opus 5 should be given plenty of it at their top effort levels, `xhigh` and `max`. For both models, 64k tokens is a sensible first allowance, to be adjusted afterward. The Messages API field that sets this allowance is `max_tokens`.